**Q: A teammate says IP validation in the MCP tunnel proxy is safe to disable for internal servers, and that doing so would clear our `IP validation failed` errors. Should we?**

Leave IP validation on. In a Claude Enterprise MCP tunnel, the way to handle `IP validation failed` is to find out which address the MCP server's hostname resolves to. Run the lookup on the proxy's host or, with a Helm install, from a pod in the cluster, using your server's hostname:

```bash
dig +short docs-mcp.example.corp
```

Then judge the result. Allow another address range only when the address is legitimate, and apply the change after you edit the setting. On research preview tunnels, these steps require release 3.0.0 or later.